The Kubernetes RuntimeClass used by self-hosted Claude Managed Agents controls two properties of sandbox pods at once: the runtime they use and the nodes they are placed on. Adopting `runc`, the standard container runtime, therefore takes two actions involving the class. You create a RuntimeClass for `runc` in the cluster, and you name that class in `cma-values.yaml`, the sandbox values file.